**Q: Chrome is on by default in my Claude Code setup. How do I skip it for a single session without changing the setting?**

Start that session from your terminal with the `--no-chrome` flag:

```bash
claude --no-chrome
```

This launches one Claude Code CLI session without Chrome. The **Enabled by default** setting, which connects Claude Code to the Claude in Chrome browser extension without the `--chrome` flag, stays on, so you have nothing to switch back afterward. If you find that you want most sessions to be browser-free, do the reverse: run `/chrome`, turn the setting off, and pass `--chrome` only when you need the browser.